Developers whose Zoom Video SDK callbacks never fire on Windows can find an explanation in a troubleshooting file named `windows-message-loop.md`. Its full path is `partner-built/zoom-plugin/skills/video-sdk/windows/troubleshooting/windows-message-loop.md` in the anthropics/knowledge-work-plugins repository on GitHub. The file is part of the `video-sdk` skill of the Zoom plugin, the Claude plugin that helps plan, build and debug integrations with Zoom.